History keeps growing after a first summary, and eventually it may need shrinking again. The procedure on the Claude API starts from the summary in use: a request that begins with that block asks for another summary, and the block that comes back takes the old one's place from then on. `context_management` has to be absent from the summarizing request. The request field that triggers this is `compaction`, part of the on-demand compaction beta `compact-2026-09-04`.